**A shared client library and the three sampling parameters**

*I maintain an internal wrapper around the Claude Messages API. Different teams pin different API versions and models. Under what conditions will passing `temperature`, `top_p` or `top_k` break a request?*

Two conditions matter, and they depend on the API version. From API version `2026-10-21` onward, a request carrying any one of those three parameters gets a 400 error, whichever model it names. On versions older than that, the model matters: Claude 4.7 and later models, along with Claude Mythos Preview, can return a 400 error for them. Since your wrapper serves both groups, strip `temperature`, `top_p` and `top_k` from every outgoing request and have teams guide Claude through their prompts.